# Decision guide: choosing a transport for an MCP server used with Claude.ai

This guide follows the draft deprecation announcement "Streamable HTTP recommended for new MCP servers" in the GitHub repository anthropics/claude-ai-mcp. The file is marked "Draft - needs comms review", so its advice should be read as draft guidance. MCP stands for Model Context Protocol, and the choice is between two transports, Streamable HTTP and SSE (Server-Sent Events).

**Are you building a new server?**
Use Streamable HTTP transport. The draft lists this under "Action Required" as a direct instruction, and its summary recommends Streamable HTTP over SSE for all new MCP servers.

**Do you already run a server on SSE?**
Consider migrating it to Streamable HTTP. The wording for this case is softer than for new servers: the draft asks operators to consider the move and gives no deadline for it.

**What happens if the existing server stays on SSE?**
According to the draft, it will keep working with Claude.ai. Its functionality may be reduced over time, however. The draft names two forms that this could take: sessions may persist less, and re-initialization may happen more often.

**A case with both kinds of server.**
Suppose a team runs one SSE server and is about to write a second server. Under the draft, the second one should be built on Streamable HTTP. The first one can go on running, and the team weighs a migration against the chance of reduced session persistence and more frequent re-initialization.